A Claude Tag Bundle credential, which is a secret a Bundle keeps for an outside service, can be limited to paths that begin a certain way, such as `/api/v1/`. At most 8 such beginnings are allowed, each no longer than 128 bytes and each opening with `/`. Sending null or an empty list removes the limit so that every path is allowed. The parameter is `path_prefixes` in the beta Update Bundle Credential endpoint of the Claude API, and it is always sent as the complete list. Matching previously unmatched requests requires sending the secret too.